A spotless result arrived on the first try: no lost reasoning in any saved session of a museum audio-guide chatbot built on Claude Fable 5.1. The developer knows her code rewrites old messages, so the result surprises her.

She was testing preserved thinking, the Claude API check that verifies each replayed `thinking` block against the conversation that produced it. The check needs blocks to verify. A test slice (the set of captured conversations being replayed) that never replays a thinking block gets a perfect score and proves nothing about the harness.

The replayed-thinking count is therefore the first number to read, on every run. The probe script `drop_block_probe.py` warns when a conversation's maximum replayed-thinking count is zero. If that warning covers her sessions, the measurement is broken and she needs captures whose requests send earlier thinking back.